**So I have an API key for my whole organization plus a `wrkspc_...` string. I figured they get joined into one credential, something like key:workspace. Is that how the Claude API wants them?**

They stay apart, one header each. In a raw HTTP call, `x-api-key` carries the key and handles authentication. The workspace ID goes in `anthropic-workspace-id`, which a key scoped to the whole organization requires:

```bash
curl https://api.anthropic.com/v1/messages \
  -H "Content-Type: application/json" \
  -H "x-api-key: $ANTHROPIC_API_KEY" \
  -H "anthropic-version: 2026-10-21" \
  -H "anthropic-workspace-id: wrkspc_..." \
  -d '{"model":"claude-opus-5-6","max_tokens":16000,"messages":[{"role":"user","content":"Hello"}]}'
```

Replace `wrkspc_...` with your full workspace ID. When you call the Admin API, remove the `anthropic-workspace-id` line, since Admin API requests refuse that header.